**Plugins in a Claude Tag Bundle**

A Claude Tag Bundle, identified by a string starting with `capp_`, holds a list of Plugins. Those Plugins load in the sessions that can use the Bundle. The Claude API's beta Update Bundle Plugins method replaces the list through its `plugin_ids` parameter and returns it as a `BetaClaudeTagBundlePlugins` object, except for Bundles managed in claude.ai, where the update returns HTTP 400.